A backend developer is writing the "remove my account connection" routine for a project-tracking app. Each customer's GitHub token is stored for the app's agent, and he is looking for the calls that retire a single token and the container that holds it.

In Claude Managed Agents that container is a vault, which holds per-end-user credentials so that each user's tokens stay separate. Vaults and credentials each have their own archive endpoint, so the Python SDK offers two calls:

```python
# Archive one credential; name its vault with vault_id
client.beta.vaults.credentials.archive(credential.id, vault_id=vault.id)

# Archive the vault
client.beta.vaults.archive(vault.id)
```

The credential call takes the credential's ID positionally and the ID of its vault as `vault_id`. The vault call takes only the vault's ID. `client` is an `Anthropic()` instance. Archiving keeps the record for audit and retrieval. Archiving a vault does not automatically archive its credentials, so a full cleanup needs both calls, credentials first.